Building a cabinet-design agent, a developer sketches middleware that injects "the plan above may be incomplete" into the chat whenever the planning model runs out of room.

The Messages API already covers this for the advisor tool (`advisor_20260301`, beta header `advisor-tool-2026-03-01`), which lets an executor such as Claude Sonnet 5.6 consult a stronger advisor model. If the advisor hits its cap, the API appends a line with your cap's value to the advice text:

```text
[Advisor output truncated at max_tokens=2048.]
```

The executor gets that notice in its own context, so no injected message is needed. When the advisor returns a plaintext `advisor_result`, your client can read the line too. It appears only when `max_tokens` is set on the tool definition, and the result block's `stop_reason: "max_tokens"` follows the same condition.